Turning a typed keyword into matching cities, each with coordinates, is something the Amadeus Travel Builder APIs can do, and a country can optionally be given to narrow the match. An IATA city code accompanies a city only where that city has such a code. In the Amadeus Travel Builder plugin that Amadeus makes for Claude, code for this lookup is written with the `city-search` component.